Managed Agents on the Claude API has classifier refusals in beta. When a safety classifier refuses, the agent's turn ends and the session goes idle. The supported models are Claude Fable 5.2, Claude Fable 5.1, Claude Fable 5, Claude Opus 5.6, Claude Opus 5.5, Claude Opus 5, Claude Sonnet 5.6, Claude Sonnet 5.5 and Claude Haiku 5.5. No Claude Mythos model is on that list.